Farida manages production for a clothing brand whose factories and agents are in Dhaka, Chennai, Karachi and Colombo. Specification sheets keep coming back with misunderstandings, and she would like each agent to rework them with an AI assistant, provided it is offered in all four countries.

Claude meets that condition. Bangladesh, India, Pakistan and Sri Lanka are each supported, and the full set of South Asian locations where Claude can be accessed is Bangladesh, Bhutan, India, the Maldives, Nepal, Pakistan and Sri Lanka. A knitwear workshop she is considering in Kathmandu would therefore be in a supported country too. To show her agents the confirmation, she can send them to the Claude Help Center article "Where can I access Claude?", where each of these countries appears by name.